# Checklist: a periodic inventory of MCP tunnels across workspaces

Organizations with several workspaces can accumulate tunnels that no one uses. This checklist splits the inventory between a reviewer and an admin. It applies to MCP tunnels on Claude Platform, a research preview feature (access is by request) that routes traffic to MCP servers in a private network.

**Part 1: survey (the developer role is enough)**

1. Open `platform.claude.com/workspaces/default/resources/mcp-tunnels` in the Claude Console. The developer role has view-only access to this page and to each tunnel's details.
2. Choose a workspace in the sidebar's workspace picker. Every tunnel belongs to one workspace, so repeat the remaining steps for each workspace.
3. Set the list filter to **All** so that archived tunnels are included in the view.
4. Switch the filter to **Archived** and write down the tunnels already retired. They are still listed, but they accept no connections and cannot be returned to use.
5. For each remaining tunnel, record its name, its domain (of the form `abcd1234.tunnel.anthropic.com`), and its workspace, then ask the owning team whether it is still needed.

**Part 2: retire (the admin role is required)**

6. Hand the confirmed list to someone with the organization's admin role. Archiving belongs to the same role that creates tunnels, rotates the token, and manages certificates, and a developer cannot perform it.
7. On the same page, select the workspace that holds the first tunnel on the list.
8. Match the tunnel against the recorded name and domain before going further, because the next step cannot be reversed.
9. Open that tunnel's row menu and select **Archive**. The tunnel stops accepting connections at once.
10. Filter by **Archived** to confirm that the tunnel now appears there, then continue with the next entry.